**We run Claude Managed Agents sandboxes on Kubernetes with the `cma-sandboxes` chart, and our agents need Python and Git. I figure I rebuild just the sandbox image and leave the rest alone?**

Build both images. For the `cma-sandboxes` Helm chart (Managed Agents is in beta), adding tools goes like this:

1. Build both images from the `anthropics/anthropic-cli` repository at the release's tag. The Install part of the Kubernetes install guide in that repository has the commands.
2. Push them to your own registry under the names `cma-dispatcher` and `cma-sandbox`, using the chart's version as the tag.
3. Set the chart's `image.registry` value to that registry.

Check your digests as well. If you pin image digests, use the digests of the images that you built.